The alts-brief skill in Anthropic's Claude for Financial Advisors plugin tells Claude what to do once an advisor names the book of record for a household's liquid book. Its reply opens, before the first read to that platform, with an offer of text to paste into Settings → General → Instructions for Claude: "For the [household] household, treat [system] as the book of record for the liquid book and IPS target. Don't ask me to choose again for this household." Claude can't write those settings, so it must never offer to save the choice itself or say it has.